**Why the lead agent doesn't fill up when eight contracts are read**

When eight long contracts are handed to eight helpers, the lead agent receives eight write-ups rather than the full text of every contract. Each helper starts on an empty context window, and all of them work at the same time inside the container they share. Claude Managed Agents (beta) provides this through the multiagent session, where the lead agent is the coordinator, the helpers are subagents, and every delegated piece occupies a separate thread.